**Shared skills and plugins are view-only**

A shared skill or plugin is one that a user in a Claude Team or Enterprise organization passes to colleagues or to a group. Shared items are view-only for the people who receive them. They also stay off until the recipient chooses to enable them. A recipient can enable the item and use it, but can't edit its contents.